# Checklist: watching what shapes Claude's context in Claude Code

Instruction files, settings, skills and compaction all affect what Claude works with during a session. Claude Code has hook events for each.

- [ ] **Instruction files.** Hook `InstructionsLoaded` to see a CLAUDE.md or `.claude/rules/*.md` file enter context. The event fires at session start and again whenever such files are lazily loaded mid-session.
- [ ] **Configuration edits.** Hook `ConfigChange`, which fires when a configuration file changes while a session is running. This entry in `~/.claude/settings.json` appends each event to a log:

```json
{
  "hooks": {
    "ConfigChange": [
      {
        "matcher": "",
        "hooks": [
          {
            "type": "command",
            "command": "jq -c '{timestamp: now | todate, source: .source, file: .file_path}' >> ~/claude-config-audit.log"
          }
        ]
      }
    ]
  }
}
```

- [ ] **Other files on disk.** Hook `FileChanged` and list the filenames to watch in its `matcher`, separated by `|`. The event fires when one of the watched files changes. When building the watch list, Claude Code reads the value as literal filenames, not as a regex.
- [ ] **Shell commands from skills.** Hook `PreSkillShellCommand` to examine a skill's injected shell command before it runs. A hook on this event can block the command.
- [ ] **Compaction.** When the context window fills, compaction summarizes the conversation and can lose details. Hook `PreCompact` to act before compaction and `PostCompact` to act after it completes. To put reminders back into context afterward, use a `SessionStart` hook with a `compact` matcher, whose plain-text stdout Claude Code adds to Claude's context.